**What does the breakdown-diagnosis skill in Claude for Manufacturing actually do when one of our machines stops?**

It assembles the evidence about the failure and ranks the likely causes. The skill, part of Anthropic's Claude for Manufacturing plugin, reads the sensor window (the readings from the period before the failure) and the asset's maintenance history, including the free-text close-out notes that technicians actually wrote on earlier jobs. It also reads photos of what the technicians can see and consults the manufacturer's troubleshooting tree. Any safety implication is surfaced before the diagnosis.

The output is always a draft. The technician is the one who applies it.